**Q: What citation conventions does the clinical trial protocol skill follow? And what if the manufacturer's brochure details aren't settled yet?**

Conventions vary by reference category in Section 11 of protocols drafted with Anthropic's clinical trial protocol skill. Similar clinical trials carry their ClinicalTrials.gov NCT identifier, using this template:

```
[Authors]. [Title]. [Journal]. [Year];[Vol]:[Pages]. ClinicalTrials.gov Identifier: NCT[number].
```

Background literature, meaning key publications on the disease, the intervention's mechanism and prior studies, uses a standard citation format in AMA or Vancouver style.

Intervention documentation covers the manufacturer's Investigator's Brochure or IFU (Instructions for Use) and a device's technical specifications. Claude is told to mark the brochure or IFU entry TBD if needed, and the technical specifications entry TBD if applicable.